Error handling for the Claude API's text editor tool (`str_replace_based_edit_tool`) should cover four common cases: a file that isn't found, a `str_replace` that matches multiple locations, a `str_replace` that matches nothing, and a permission error. The tool runs client-side, so your application detects these problems itself. For every one of them, it returns an appropriate error message to Claude in a `tool_result` block that carries `"is_error": true`.